One hundred workspace IDs is the most that can be sent when narrowing Anthropic telemetry destinations by workspace in Terraform. A destination is returned if it covers at least one of the listed `wrkspc_...` workspaces, and supplying an empty list produces no matches at all. The IDs are sent as `workspace_ids[]`, and the argument that holds them is `workspace_ids` on the Anthropic Terraform provider's `anthropic_telemetry_destinations` data source.

```hcl
data "anthropic_telemetry_destinations" "none" {
  workspace_ids = [] # matches nothing
}
```